When the container started for a self-hosted Claude Managed Agents work item handles the stop call itself, the orchestrator's work poller should stay out of it. Unless told otherwise, that poller posts a stop signal of its own as soon as its iterator has exited. A Go orchestrator prevents this by putting `AutoStop: param.NewOpt(false)` in `environments.WorkPollerOptions`, and a Python orchestrator does it by passing `False` for `auto_stop` to `client.beta.environments.work.poller()`.